Sara, a backend engineer, watches Claude Code read a file in her payments folder, receive that folder's `AGENTS.md`, and then branch off a copy of the conversation. She asks whether the copy receives the same instructions a second time.

That depends on how the fork began. In the two modes that load `AGENTS.md`, the built-in agents-md mod hooks `agent.spawn` on `fork: true`. A fork started by the Agent tool shares its parent's prompt prefix, so the mod copies the nested files already delivered to the parent loop into the fork's loop and does not attach them again. A run that resumes a fork passes untouched, and the fork keeps its own set. A fork that no tool call starts (`/fork`, `/subtask`, `/btw`'s fork key, with an empty `tool_use_id`) starts from an empty set, since it may hold an older transcript than its parent's.